Asking a reviewer to report everything produces a list in which serious bugs sit beside minor or uncertain ones. To keep that list sortable without losing entries, have the model say how sure it is and how severe each item looks:

```text
For each finding, include your confidence level and an estimated severity so a downstream filter can rank them.
```

This line is part of the recommended coverage-first review prompt for Claude Opus 4.8, where findings are labeled for later ranking rather than withheld.